A freelance translator named Idris spends his first hour each morning on chores: finding a client's last message, answering it, fitting a call into the week and sorting the inbox. He asks whether Claude could take these on in his Titan mailbox. The Claude marketplace listing for the Titan Email plugin says that it can, through the Titan MCP integration, which links Claude to a Titan business email account. According to the listing, Claude can search and read mail, reply and send on the user's behalf, check availability and book meetings, manage a to-do list, and organize the inbox with labels. One condition matters before Idris counts on any of this: availability depends on his Titan plan, which varies by provider. The listing directs users to the documentation for details.